The actvox-team-setup skill in the ActVox plugin for Claude is for users who want to set up or reorganize an ActVox workspace for a team, a project or a client. The setup it describes consists of sections, a task board, a status page and ACTVOX.md. The skill interviews the user first, and after that it proposes an exact structure.